A product manager at a wedding venue marketplace asks whether any cloud offers a finished, non-beta way to let Claude click through caterers' booking sites. She hopes that switching providers would change the answer.

It would not. The feature that fits is the pair of browser and computer use toolsets in the Python and TypeScript SDKs, which connect Claude to a browser or desktop that the team supplies. They are in beta on select models only. The status is the same wherever they are offered: the Claude API, Claude Models on Google Cloud, Amazon Bedrock, Claude Platform on AWS and Microsoft Foundry each list the Messages API as Beta.

What does change between platforms is the model list, so the team should confirm that its model is listed for its platform. Managed Agents does not offer the toolsets at all.